**Q: What should a bash script check before it parses a plugin settings file?**

Two things: that the file exists and that it can be read. The parsing guide in plugin-dev's plugin-settings skill (`parsing-techniques.md` in anthropics/claude-plugins-official), which covers `.claude/plugin-name.local.md` files for Claude Code plugins, tests each condition separately:

```bash
FILE=".claude/my-plugin.local.md"

if [[ ! -f "$FILE" ]]; then
  echo "Settings file not found" >&2
  exit 1
fi

if [[ ! -r "$FILE" ]]; then
  echo "Settings file not readable" >&2
  exit 1
fi
```

The `-f` test catches a missing file, and the `-r` test catches one that the script cannot read. In both cases the message goes to stderr through `>&2`, and the script stops with `exit 1`.